**What is the HIPAA status of Agent Skills on Claude Platform?**

*Quick check. And is it only about uploading Skills, or also about using them in a request?*

Agent Skills are not HIPAA eligible, and that status covers both cases. It applies to the `/v1/skills` endpoint and also to `/v1/messages` requests that use `skills`. A Skill is a package of instructions, metadata and optional resources that Claude uses when relevant, and the ineligibility attaches to the feature on both endpoints. The other data handling status for Skills is the same: they are not eligible for zero data retention either, and Skill data is retained according to the standard policy.